**Code with Claude Tokyo: opening keynote**

The opening keynote of Code with Claude, Anthropic's event in Tokyo, was scheduled for 09:00–10:00 on the main stage. The agenda named four speakers for it, all from Anthropic: Angela Jiang, Cat Wu, Dianne Penn and Katelyn Lesse. In the day's program, the keynote came directly after check-in and breakfast (08:00–09:00) and was followed by a morning break from 10:00 to 10:30.